**Q: One of my products had a great March, so my March marketing must have worked. Claude's content-strategy skill will tell me to push it again in May, right?**

No, the content-strategy skill in Anthropic's Small Business plugin treats that reasoning as a mistake. It warns that a sales peak in March doesn't mean March marketing caused it, because the peak might be seasonal demand. Pushing hard on a slow-moving product just because it sold well once wastes creative energy, according to the skill.

Claude is told to check first whether the peak is seasonal or a one-off spike. A seasonal peak means positioning the product for March next year. With a one-off spike, the instruction is not to over-index on it, meaning not to give that single month too much weight.